**The `granular-scopes.md` reference in the Zoom plugin**

`granular-scopes.md` is a reference file inside the OAuth skill of the Zoom plugin, a partner-built Claude plugin kept in Anthropic's knowledge-work-plugins GitHub repository. It is made of tables that pair each Zoom API endpoint with the granular OAuth scopes listed for it. Scope names in these tables are built as product, action and resource separated by colons, and some carry a final `:admin` or `:master` suffix. One voicemail scope appears in all three forms:

```
phone:read:voicemail
phone:read:voicemail:admin
phone:read:voicemail:master
```